**Does "Claude Platform" in the AWS product name settle it?**

*The single-profile route for Enterprise Frontier Safeguards is for Claude Platform. Ours is called Claude Platform on AWS, so I figure we qualify and can create the profile today.*

The name is misleading you here. For Enterprise Frontier Safeguards (EFS), Claude Platform on AWS counts as a cloud platform, and on any cloud platform you ask your account team before you create any user profiles.

The route you're describing, in which one approved user profile covers the whole application, is for Claude Platform. Hold off on creating a profile, and make the conversation with your account team the first item. EFS availability guidance also tells you where to start on your particular platform.